A departing developer keeps their access to the company's model provider or gateway even after being dropped from the organization, so that access has to be taken away separately and first. Next comes a request that the developer sign out of Claude Code with `claude auth logout`; if that isn't possible, the administrator continues anyway. Taking the developer out of the organization is the last action in this offboarding order for Claude Code under the Enterprise Admin Console.